**Walkthrough: one Messages API request, three ways of sending it**

Suppose an agent's script runs in a `limited` cloud sandbox, the restricted-network option in Claude Managed Agents (beta, header `managed-agents-2026-04-01`). The script holds a valid API key and sends a Messages API retry that redeems a fallback credit. A valid key is no guarantee here, because the Claude API applies sandbox restrictions to such calls regardless.

*Sent by hand-written code.* The response is a 400 whose message includes `cannot be redeemed from a sandbox with restricted network access; retry without it`. The script's author can move the call out of the sandbox. After this particular error, sending the request again with the credit left off is also allowed.

*Sent through Claude Code or the Claude Agent SDK.* These tools take the second path on their own: once the redemption is rejected, they retry without the credit, so the developer writes nothing extra.

*Sent in best-effort mode.* The 400 for the credit is never returned. If the retry carries no appended assistant message, it runs at the normal price, so the absence of an error should not be read as a sign that a discount was applied.

None of the three paths calls for changing the environment's networking. A restriction message can end with a suggestion to use a sandbox with full or unrestricted network access, and acting on it would be a mistake: under `unrestricted` networking, whatever is in the sandbox can be sent out of it. Moving the call, or dropping the credit, avoids that exposure.